**Telling added, updated, deleted and finished transcription text apart**

Live transcription text in a Zoom meeting can be added, updated, deleted or completed as a sentence, and a Windows Meeting SDK app distinguishes these cases by an operation type. Besides those four, the Zoom plugin's captions guide (anthropics/knowledge-work-plugins) shows a `None` value, set to 0, and a `NotSupported` value. All six share the prefix `SDK_LiveTranscription_OperationType_` and belong to the enum `SDKLiveTranscriptionOperationType`.

```cpp
enum SDKLiveTranscriptionOperationType {
    SDK_LiveTranscription_OperationType_None = 0,
    SDK_LiveTranscription_OperationType_Add,
    SDK_LiveTranscription_OperationType_Update,
    SDK_LiveTranscription_OperationType_Delete,
    SDK_LiveTranscription_OperationType_Complete,
    SDK_LiveTranscription_OperationType_NotSupported
};
```